Claude Haiku 5.5 fits applications in which response speed is critical. It provides the fastest response times and keeps high intelligence while doing so. Requests to the Claude API identify it by the model ID `claude-haiku-5-5`, which in the Anthropic Python SDK goes in the `model` argument of `client.messages.create`:

```python
model="claude-haiku-5-5"
```

Selecting it is one way to reduce latency, the time a model takes to process a prompt and generate an output.